# Five misconceptions about turning off thinking in Claude requests

Turning off thinking means setting `thinking.type` to a value that the model accepts, so that Claude replies with no reasoning first. The beliefs below sound reasonable and are wrong.

**"Any Claude Platform product has this switch."** Only the Messages API has it, and only on select models. Thinking is always on in Managed Agents, where the control to use is effort on the agent's model.

**"Zero data retention applies without conditions."** Calls to `/v1/messages` with `thinking` are eligible for zero data retention, but restrictions apply to Covered Models. The feature is also eligible for HIPAA readiness.

**"HIPAA eligibility extends to every thinking feature."** Thinking titles are an exception and aren't HIPAA eligible. They are tied to the `thinking-display-titles-2026-12-01` beta header, and a HIPAA-enabled organization that sends this header receives a 400 error.

**"Switching thinking off mid-conversation removes the cost of earlier thinking."** Thinking blocks kept from earlier turns are still billed as input. The switch adds a cost of its own, because a change to `thinking.type` makes cached messages miss.

**"Claude Opus 4.7 supports it on every platform."** It has one gap: Microsoft Foundry (hosted on Azure) doesn't list Claude Opus 4.7 for turning off thinking. The model can turn off thinking on these platforms:

- the Claude API
- Amazon Bedrock and Amazon Bedrock (bedrock-runtime)
- Claude Platform on AWS
- Claude Models on Google Cloud, both Anthropic managed and Google managed
- Microsoft Foundry (hosted on Anthropic)